Priya maintains an internal MCP (Model Context Protocol) server whose instructions run to about 7,000 characters. In Claude Code, Claude seems to miss the rules written near the end. The cause is a default cut: server instructions and the descriptions of tools loaded upfront stop at 4,096 characters, while descriptions of tools loaded on demand through tool search stop at 16,384.

On Claude Code v2.1.280 or later, she can set the environment variable `CLAUDE_CODE_MAX_MCP_DESCRIPTION_LENGTH` to a number of characters:

```bash
CLAUDE_CODE_MAX_MCP_DESCRIPTION_LENGTH=8192 claude
```

Claude Code applies that single number to both limits for the MCP servers in her session. At `8192`, her instructions now fit, because the 4,096 limit goes up. The 16,384 limit for descriptions loaded through tool search drops to 8,192, though, so very long descriptions on her other servers get cut sooner than before.